Users of an event-planning assistant must pick "seating chart", "vendor brief" or "run of show" from a dropdown, and the app then inserts the matching long instructions into the prompt. Planners often choose wrongly, and the developer would rather drop the menu.

Agent Skills on the Claude API handle this selection. A Skill is a folder of instructions, scripts and resources with a name and a description. When a Messages API request to a supported model such as `claude-opus-5-6` lists Skills in its `container`, Claude first receives only each Skill's metadata, the name and description, in the system prompt. It then loads and uses a Skill automatically when that Skill is relevant, reading the full instructions only when needed.

The developer uploads three custom Skills, describes each one's purpose in its `description`, lists them under `container["skills"]`, and adds the `code_execution_20250825` tool named `code_execution`.